Lessons learned from Anthropic's customers, together with insights from Anthropic's Applied AI team, supply the basis for a set of best practices on deploying agentic coding tools like Claude Code throughout an organization. Those practices are collected in Anthropic's guide on scaling agentic coding across an organization, which is published on claude.com and credits both origins in its foreword.